`bootstrapEnabled`, `bootstrapUrl` and `bootstrapOidc` are labeled "MDM only" in Claude Desktop on 3P. The label means that they can be set only in an MDM profile or the local configuration file. If a bootstrap server, the HTTPS endpoint that returns a per-user JSON config overlay, includes any of them in its response, the app ignores it. None of the three is available in the Admin Console. All three date from version 1.10628.0.